`validate-agent.sh` and `test-agent-trigger.sh` are the two utility scripts that the agent-development skill lists as development tools in its `scripts/` directory. The skill is part of the plugin-dev toolkit for building Claude Code plugins, found in the GitHub repository anthropics/claude-plugins-official. `validate-agent.sh` validates the structure of an agent file, which is a Markdown file with YAML frontmatter. `test-agent-trigger.sh` tests whether an agent triggers correctly.